A computer science student wants Zoom to tell her class project whenever a study call ends. Her server runs on her laptop, and she asks what she must supply at minimum and whether her current address will do.

The webhook subscriptions reference of the partner-built Zoom plugin, found in Anthropic's knowledge-work-plugins repository, lists two required settings for a subscription. One is `notification_endpoint_url`, the address that receives notifications; it is an HTTPS endpoint and must be publicly accessible. The other is `events`, an array of the event types to subscribe to.

```json
{
  "notification_endpoint_url": "https://your-server.com/zoom/webhook",
  "events": ["meeting.ended"]
}
```

An address reachable only on her own machine does not meet the first condition. For local development, the reference suggests exposing the local endpoint with ngrok, using `ngrok http 3000`.